**`items.initial_events.user_message.content.image.source` in `anthropic_beta_deployments`**

`items.initial_events.user_message.content.image.source` is a read-only block in the `anthropic_beta_deployments` data source of the Anthropic Terraform provider, a public beta that manages an Anthropic organization and Claude Managed Agents resources as code. The block describes where an image in a deployment's initial user message comes from. Initial events are the events sent to each session immediately after creation, and a user message is one kind of initial event. Three nested attributes make up the block:

```
items.initial_events.user_message.content.image.source
  base64
  file
  url
```